Leila designs software for a clinic scheduling product and believes the team needs a new multi-step picker. Her colleagues will ask why the existing dropdown and calendar can't do the job, so her proposal has to make that case.

The extend template of the design-system skill in Anthropic's Design plugin, run with `/design-system extend [pattern]`, is ordered around that argument. It starts with the problem, meaning the user need or gap being addressed. A table of existing related components follows, with the columns "Related Component", "Similarity" and "Why It's Not Enough". The proposed design comes next: API/props, variants, states, and the color, spacing and typography tokens used. After an accessibility part, the template ends with open questions, such as decisions that need design review and edge cases to resolve. Leila's dropdown and calendar belong in the existing-components table.